The brief for a fitness coaching app on the Claude API says that workout suggestions must arrive in under two seconds. One test of a new setup came in at 1.9 seconds and the next at 2.1, and the developer and her manager disagree about whether the goal is met.

A measured latency search, in which many latency changes are weighed on an eval, avoids that dispute by defining "meets the target" before anything is compared. The definition belongs in the first decision rule, next to the wait and its percentile. One workable example is that the point estimate is under the target in every pass, a pass being a run of the competing setups and the current setup over the same tasks. Under that wording, the setup that hit 2.1 seconds in one pass has not met the target.